Long lists of hosts or ports can be cut short when the Activity Feed records a Claude Tag domain entry. Before treating the list in a `ccr_agent_proxy_rule_created` or `ccr_agent_proxy_rule_updated` event as complete, check whether it was shortened. The event signals a cut host list by setting `hosts_truncated` to `true`, and a cut port list by setting `ports_truncated` to `true`. Such events follow edits in claude.ai as well as requests to the beta Claude Tag API, which is limited to Claude Enterprise organizations.